Mei built a custom catalog-lookup tool for a bookshop's assistant, and the tool's results include links to publisher pages. She wonders whether the assistant, a Managed Agents agent on Amazon Bedrock, may open links that arrive this way.

The `anthropic_beta_bedrock_agent` data source, part of the public-beta Anthropic Terraform provider, reports this in a read-only attribute:

```
tools.agent_toolset_20260401.configs.web_fetch.url_sources.client_tool_results
```

That attribute states which custom tools' results contribute URLs that the web_fetch tool may fetch. Mei finds that it is null and at first takes that to mean nothing is permitted. The meaning is the reverse: `client_tool_results` is null when not set, and an unset value allows every custom tool's results. Links returned by her catalog-lookup tool therefore count as URLs that web_fetch may fetch.